**Reviewing a teammate's pull request: it moves our vision calls to `claude-opus-5-6` for sharper input, but adds no header or flag. Is something missing?**

The change is complete as it stands. Claude 4.7 and later models, Claude Opus 5.6 among them, sit in the high-resolution vision tier, and that support is on automatically. It needs neither a beta header nor any client-side opt-in.

On this tier an image may measure up to 2,576 px on its long edge and use up to 4,784 visual tokens, a visual token being one 28×28-pixel patch. All other models use the standard tier, limited to 1,568 px and 1,568 tokens. Check the budget before merging, because the same image can use up to roughly three times the visual tokens it would on a standard-tier model.